A home-made lint rule at a funicular railway's ticketing team flags any dated string that has a later sibling. This morning it flagged one line in the Python job where Claude checks seat counts on an internal server:

```python
betas=["mcp-client-2025-11-20"]
```

The warning can be suppressed. The job reaches that server through MCP tunnels on Claude Platform, the research preview that links a workspace to private Model Context Protocol (MCP) servers. On the Messages API, tunnel requests require one beta header, which the Python SDK takes through `betas` in `client.beta.messages.create`. The value `mcp-client-2025-11-20` fulfils that rule. So does `mcp-client-2026-09-15`, and so does `mcp-client-2026-11-21`, so the existence of later dates does not disqualify the 2025 value.

The team should not swap in `mcp-tunnels-2026-06-22` on the strength of its name: that is a separate beta, used by the Tunnels API.